# Self-test: four questions on Claude Enterprise MCP tunnels, with answers

An MCP tunnel is created in claude.ai by an Owner, and its stack is deployed by an engineer. Answer each question before reading on.

**1. An internal MCP server speaks Streamable HTTP and accepts unauthenticated calls. Is it ready for the tunnel?**

No. The transport is right, but servers behind the tunnel must also require OAuth and fit the limits for MCP servers.

**2. `cosign verify` succeeded on the `tunnel-client` image. What remains to be checked?**

That image still needs its provenance checked with `cosign verify-attestation --type slsaprovenance1`. Both the signature check and the provenance check also apply to the other two artifacts. The full set is:

```text
us-docker.pkg.dev/anthropic-public-registry/charts/tunnel@<chart-digest>
us-docker.pkg.dev/anthropic-public-registry/images/tunnel-gateway@<gateway-digest>
us-docker.pkg.dev/anthropic-public-registry/images/tunnel-client@<client-digest>
```

Three artifacts with two checks apiece make six cosign runs.

**3. One cluster, installed with Helm, may not be given a setup token. Nobody objects to the CA key being in the deployment. Which certificate option applies?**

**Your own CA.** The stack's proxy, `mcp-proxy`, needs a server certificate from a certificate authority (CA) that the tunnel trusts. The rule is to take the first option that fits. **Your own server certificate** comes first, but it is meant for keeping the CA key out of the deployment. **Your own CA** fits a deployment that can't have a setup token or can't reach `api.anthropic.com`. You create the CA, and its key ends up in the deployment.

**4. A tunnel already exists, and a second install of it is planned. Does the Owner click Create tunnel?**

No. The Owner opens the page of the existing tunnel and creates a new connect token, the credential that a tunnel client connects with, named for the new install.